The Anthropic Python SDK sends an extended thinking request through `client.messages.create`. Here Claude Haiku 4.5 gets a 10,000-token budget inside a 16,000-token limit, and `match block.type` sorts the returned `content` into `"thinking"` blocks and `"text"` blocks. The mode is deprecated, and Claude 4.7 and later models return a 400 error for it.

```python
import anthropic

client = anthropic.Anthropic()

response = client.messages.create(
    model="claude-haiku-4-5",
    max_tokens=16000,
    thinking={"type": "enabled", "budget_tokens": 10000},
    messages=[{"role": "user", "content": "Is 1,001 prime? Explain."}],
)

for block in response.content:
    match block.type:
        case "thinking":
            print(f"Thinking: {block.thinking}\n")
        case "text":
            print(f"Answer: {block.text}")
```